Spec sheets at a lighting distributor live as PDFs, and the product lookup tool has always sent them back as document blocks. Now the developer wants Claude to compare wattage across 25 fixtures in one script, and those replies are being rejected.

The comparison relies on programmatic tool calling on the Claude API: Claude's code calls tools from a code execution container, using `code_execution_20260120` or a later tool version. A `tool_result` that answers one of these calls must have a string or `text` blocks as its `content`. Document blocks, image blocks and every other block type are rejected.

The fix is to have the tool pull the needed values out of the sheet and return them as a string:

```json
{
  "type": "tool_result",
  "tool_use_id": "toolu_01",
  "content": "{\"sku\": \"LX-20\", \"watts\": 18}"
}
```